`$client->messages` is a property access in the Anthropic PHP SDK, with no parentheses after `messages`. The method call comes one step later, on `create`. A Claude API request therefore starts from `$client = new Client();` and continues with `$client->messages->create(...)`, which the quickstart fills with three named arguments: `model`, `maxTokens` and `messages`. The example targets `claude-opus-5-6`.

```php
use Anthropic\Client;
use Anthropic\Messages\Model;

$client = new Client();

$message = $client->messages->create(
    model: Model::CLAUDE_OPUS_5_6,
    maxTokens: 1000,
    messages: [['role' => 'user', 'content' => 'Suggest a name for a bakery.']],
);
```